**Two mistakes, one status code**

One script sends an Admin API key, prefixed `sk-ant-admin01-...`, to list organizations through the Claude Compliance API. Another sends the right credential, a Compliance Access Key prefixed `sk-ant-api01-...`, to List organization users, but the key was created without the `read:compliance_user_data` scope. The first script needs a different type of key and the second needs a key with the extra scope. Both receive the same response: 403 Forbidden.